For subject lines, the email-sequence skill in Anthropic's Marketing plugin (knowledge-work-plugins repository) asks for 2-3 options per email. The options should vary in approach among curiosity, benefit-driven, urgency, personalization and question-based. They are kept under 50 characters where possible, with a note on preview behavior on mobile. Preview text runs 40-90 characters, complements the subject line without repeating it, and should add context or intrigue that makes an open more likely.